`BasicConstraints`, `KeyUsage`, and `SubjectKeyIdentifier` are the three extensions required on the certificate authority (CA) certificate that you bring to an MCP tunnel in Claude Enterprise. `BasicConstraints` must be `CA:TRUE` and must be marked critical. `KeyUsage` must include `keyCertSign`. `SubjectKeyIdentifier` must be present. These rules apply under each certificate option in which you supply the CA.